**Two renames when moving Claude API error handling from PHP to Java**

An invalid API key (401) and a network failure are the cases that trip up a port between these Anthropic SDKs, since their class names differ. Statuses 400, 403, 404, 422, 429 and 500-plus keep the same short name, although the namespace changes from `Anthropic\Core\Exceptions` to the package `com.anthropic.errors`.

| Failure | PHP | Java |
|---|---|---|
| 401 | `AuthenticationException` | `UnauthorizedException` |
| network | `APIConnectionException` | `AnthropicIoException` |
| 400 | `BadRequestException` | same |
| 403 | `PermissionDeniedException` | same |
| 404 | `NotFoundException` | same |
| 422 | `UnprocessableEntityException` | same |
| 429 | `RateLimitException` | same |
| >=500 | `InternalServerException` | same |